The Owner finds a certificate on a Claude Enterprise MCP tunnel's page that matches nothing on the engineer's list. A certificate authority (CA), old or new, whose fingerprint was never written down might be behind it. That explanation is accepted for a single certificate, only when a running proxy might still serve the CA and the tunnel had a failed, unfinished or reversed replacement, a lost CA, or a previously connected install printing blank or unlisted output. The step covering this is **Allow for a CA that you have no record of**.